Hana, a backend architect at an online language school, likes to push slow work into a batch job. She proposes saving the one-time value that Zoom returns after a teacher approves the app, then processing all of them every half hour. That value is the authorization code, and the Zoom plugin's OAuth guide says it expires in 5 minutes and should be exchanged for tokens immediately. A half-hourly batch would leave many codes past that limit.

The guide's User Authorization OAuth example does the exchange inside the `/callback` route itself. It reads `code` from the query string, verifies the `state` value that guards against CSRF attacks, and then POSTs to `https://zoom.us/oauth/token` with `grant_type=authorization_code`, the `code` and the `redirect_uri`. What Hana's system should store is the resulting `access_token` and `refresh_token`.